**Q: I thought any Claude model on Microsoft Foundry could run without data being retained. A colleague says Claude Opus 5.6 is different. Who's right?**

Your colleague. Claude Opus 5.6 is one of the Covered Models, a group that requires 30-day data retention on Foundry. The exception is for customers who qualify to use these models with zero data retention, and the way to learn whether you do is to ask your account team.

If your Azure subscription has Legacy zero data retention (Legacy ZDR), an arrangement granted on request with Anthropic's approval, separate guidance titled "Legacy zero data retention on Foundry" covers using Covered Models from that subscription. Check the retention requirement before deploying Claude Opus 5.6.